**Zoom RTMS: when does one socket for everything make sense?**

That setup is called Unified mode, meaning one connection carries all media types. The Zoom plugin's RTMS connection reference, in Anthropic's knowledge-work-plugins repository, says Unified mode is best for real-time audio+video streaming or muxing where synchronization matters. If your app combines audio and video in real time and needs them in sync, it is the mode the reference points to. For most other use cases, the reference favors Split mode, which opens one connection per media type.